A systems administrator uses two machines. On the desktop, the wheel moves through Claude's output far slower than it does in `vim`. On the laptop, a light trackpad swipe flings the conversation past what he wanted to read.

One variable handles both cases in Claude Code's fullscreen rendering, the research-preview mode with mouse support. `CLAUDE_CODE_SCROLL_SPEED` multiplies the base scroll distance and accepts any positive value up to 20. On the desktop he sets `3`, which matches the default in `vim` and similar applications:

```bash
export CLAUDE_CODE_SCROLL_SPEED=3
```

On the laptop, whose terminal already amplifies wheel events, a fraction below 1 slows the accelerated trackpad and wheel scrolling:

```bash
export CLAUDE_CODE_SCROLL_SPEED=0.25
```

The variable has no effect in the JetBrains IDE terminal, where Claude Code ignores it and applies its own scroll handling.